**`is bound to a different conversation`**

This phrase appears in the Claude API's 400 error for a thinking block that failed the prefix check, which the API reference calls the conversation check. A model with preserved thinking received a block whose preceding content or previous thinking block no longer matches. Recover by sending `"drop_block"` (beta) on that conversation's later requests. Dropping thinking has a cost, so don't apply it to every conversation to hide errors. In Python:

```python
client = anthropic.Anthropic()

response = client.beta.messages.create(
    model="claude-opus-5-6",
    max_tokens=16000,
    thinking={
        "type": "adaptive",
        "block_binding": {"prefix_mismatch_behavior": "drop_block"},
    },
    messages=messages,  # the history of the conversation that failed
    betas=["thinking-binding-controls-2026-08-01"],
)
```